# What the second model can't see

When server-side fallback (a Claude API beta, enabled with the `fallbacks` field) hands a refused request to another model, that model inherits the request but not everything around it. The gaps fall into four groups.

**Reasoning.** Preserved thinking blocks that the fallback model can't read are absent when it answers. The thinking mode can shift too: a Claude Sonnet 5.5 request that uses `between_tools` and falls back to Claude Sonnet 5 runs with `thinking: {"type": "disabled"}` and produces no thinking text. Setting `between_tools` on an entry isn't an option, since entries can't use that type.

**Tool results.** Server tools, the MCP connector, and the advisor tool remain callable. Images from MCP tools, however, are omitted once the fallback model takes over, and no error signals it. Model calls made inside your own tools are outside the reach of `fallbacks`, which covers a single request.

**Cached and condensed context.** A prompt cache is tied to one model, so the first model's cache is unavailable to the fallback model. Compaction and context editing continue to apply, although a declined summary isn't retried on another model.

**Stored and interrupted turns.** In message threads, `fallbacks` goes on every request of the thread or on none. A turn written by a fallback model isn't stored, and the API might skip a fallback model. With Resumable Messages, the fallback model begins the interrupted text afresh. A request that resumes after `max_tokens` or the server timeout has no fallback at all.